A capture only tests an application for preserved-thinking breaks on the Claude API if its assistant turns contain thinking blocks to replay. There are two ways to get them, and the rest of each request should stay identical to production. One is to run conversations on tasks that require reasoning. The other is to record them with `output_config.effort` raised, which for Claude Fable 5.2 means this request setting:

```json
"output_config": {"effort": "max"}
```